# Troubleshooting: 400 errors with the MCP connector

This entry covers two causes of 400 errors in the MCP connector, the beta Claude Messages API feature that calls tools on remote Model Context Protocol (MCP) servers.

## The request fails after you add `mcp-client-2026-11-21`

**Likely cause:** an older connector header is still being sent. A value like this one is rejected with a 400:

```
anthropic-beta: mcp-client-2026-11-21,mcp-client-2025-11-20
```

**Fix:** remove the extra name. Beta headers that start with `mcp-client` each enable a distinct connector version, so a request should carry just one, chosen from those its platform accepts. Headers for unrelated beta features can stay.

```
anthropic-beta: mcp-client-2026-11-21
```

## A conversation works for several turns and then fails

**Possible cause:** the server's tools changed. MCP servers are free to alter their tools at any moment. When the tool list is unpinned and it changes mid-conversation, the following request can fail the prefix check on thinking blocks, which produces a 400 error.

**Fix:** use `mcp-client-2026-09-15` or `mcp-client-2026-11-21`. Under either header the API records the list of tools each server returns and lets you pin it, a beta capability. Once a list is pinned, edits on the server no longer alter what Claude receives partway through the conversation.

The recorded list shows up in the response as an `mcp_tool_listing` block. Check two things in the code that builds each follow-up request:

1. The assistant message goes back unchanged, listing block included.
2. The beta header is the same one that the earlier request used.

With both in place, the API relies on the recorded list and does not query the server for its tools again.